Ingrid, a freelance mobile developer, signed in to Claude Desktop only days ago, yet a Remote Control session shows her the `Sign in again to continue` card. A friend told her to expect that card about once a month, so she suspects a fault.

The monthly figure describes other sessions. Being asked up to about once a month, for each account and organization on each computer, is routine for local, WSL, and SSH sessions in the Code tab. When the card appears in a Remote Control session, the feature to look at is Trusted Devices, which can ask for a more recent sign-in.

The opening words of the message matter too. Had Ingrid's message started with `Authentication required`, it would be a different case, the Not logged in error, and she would follow the steps for that error instead.